**`disabled_features` from a bootstrap endpoint or Entra claims**

`disabled_features` is the list of features turned off for Claude for Outlook. Besides appearing in the manifest, it can be returned by a bootstrap endpoint or by the organization's own Entra claims. A list from either of those replaces the manifest's list. An administrator who disabled `mail.delete` in the manifest to stop Claude from deleting mail must list `mail.delete` in that returned list as well.